A team behind a code review product wants to save effort by reusing an existing AWS account. That account already runs the team's own Claude traffic on Amazon Bedrock, and the plan is to add customer traffic with customer-controlled storage alongside it.

Before reusing it to become an Enterprise Frontier Safeguards (EFS) platform, the team should check two things. EFS keeps retained prompts and responses in storage that the customer controls, and a platform is a company offering it to its own customers. A platform should not use an AWS account that has EFS for its own traffic. It also should not use an account that has zero data retention.

The reason lies in the setup steps. They turn off both EFS and Enterprise Data Controls for the account, and that could end the account's zero data retention too. If either condition applies, the team picks a different AWS account for customer traffic.